An administrator who can't yet allow `ssh.exe` outbound on Windows devices has an interim way to connect Claude Desktop SSH remote sessions: use the app's built-in SSH client in place of the OpenSSH client. The session's terminal doesn't benefit, because it depends on `ssh.exe` with either client and stays blocked until that program is allowed. The switch is made by setting `sshTransport` to `builtin`, and that value should go only to Windows devices.